**I've added plenty of plugins and like to know the tool surface first. Which tools does Shopping by Supraise give Claude?**

The Shopping by Supraise plugin provides 12 tools, according to its Claude marketplace listing:

```
create_cart
create_checkout
create_surprise_plan
get_account
get_cart
get_checkout
get_product
lookup_catalog
search_catalog
search_orders
update_cart
update_checkout
```

Going by the names, three concern carts (`create_cart`, `get_cart`, `update_cart`) and three concern checkouts (`create_checkout`, `get_checkout`, `update_checkout`). Two refer to the catalog (`lookup_catalog`, `search_catalog`), and the other four are `create_surprise_plan`, `get_account`, `get_product` and `search_orders`. Even with the checkout tools present, nothing is bought inside Claude, since the user always reviews and pays on supraise.com.